Which React version a project should use with the Zoom Video SDK UI Toolkit depends on the installed toolkit package, so its peer dependencies are the place to look; React 18 is common. Matching React to what those peer dependencies require is how the Zoom plugin's `ui-toolkit/web` skill says to resolve the `peer react@"^18.0.0"` error.